Claude Opus 5 was Anthropic's latest Opus-class model when Nate Parrott, the designer who built Claude Design, published his article dated July 24, 2026. He wrote that it was better than previous Opus models at reading charts, diagrams and screenshots, which made it powerful when paired with Claude Design for creating presentation-worthy decks and memos. More generally, Parrott says the range and quality of the work Claude Design can do grows as models get better at vision.